An online course company pays to use a composer's track, as several other businesses do. When its operations lead hears the same track on a stranger's channel, he wants the company to file the complaint itself.

The takedown skill in the ip-legal plugin of Anthropic's claude-for-legal repository notes that non-exclusive licensees typically cannot send DMCA takedowns on the licensor's work. Step 1 of `/ip-legal:takedown --send` asks whether the sender owns the work outright or holds an exclusive license with takedown authority. A company that shares permission with other licensees typically has neither.

The skill gives weight to this because ownership and authority are the first things §512(f) cases look at. A notice also has to state, under penalty of perjury, that the complaining party is authorized to act on behalf of the owner of an exclusive right.